**A parser that assumes reasoning on every step will fail**

Code for a Claude API agent shouldn't expect each response in a tool loop to contain reasoning. With a supported model such as Claude Sonnet 5.6, whether to think is judged afresh for every request. Raising effort to `max` or `xhigh` doesn't remove the gaps: a request limited to handling tool results may still come back without any. Reasoning is usually heaviest right after the user speaks. To learn what happened on a given request, check whether the response includes a `thinking` block.